An hour-by-hour log of a moving company's admin session shows requests succeeding in the morning and returning 401 later on. The developer, who maintains the firm's quote-estimating assistant, changed nothing in between and wonders whether her access to the Claude Console organization was removed.

She signed in with the `ant` CLI under the `admin` profile and exported an `org:admin` token to `ANTHROPIC_AUTH_TOKEN`. That token is short-lived, and once it sits in the environment variable, nothing renews it. The first response to the 401s is to run the export again:

```bash
export ANTHROPIC_AUTH_TOKEN=$(ant auth print-credentials \
  --profile admin --access-token)
```

If the old token has expired, this command gets a new one and replaces the value in the shell. A fresh sign-in is the second step, needed only when the 401 responses continue after the re-export.